A database administrator knows what his Claude Code plugin should accomplish but not how many pieces it needs, and he wants to approve the shape before anything is written.

Phase 2, Component Planning, of the plugin-dev command `/plugin-dev:create-plugin` produces that plan. Before the phase, Claude must load the plugin-structure skill with the Skill tool so that it understands the component types. For each type needed, it works out how many, what each one does, and rough triggering or usage patterns. It then presents a table like the command's own example:

```
| Component Type | Count | Purpose |
|---|---|---|
| Skills | 5 | Hook patterns, MCP usage, deploy, configure, validate |
| Agents | 1 | Autonomous validation |
| Hooks | 0 | Not needed |
| MCP | 1 | Database integration |
```

The administrator confirms or adjusts it, yielding the confirmed list of components to create.